**Q: I was about to write a retry wrapper around my Claude API calls, since I assume the Anthropic SDK just throws on rate limits and server errors. Is that needed?**

Retrying is already built in. The Anthropic SDKs automatically resend requests that fail with a 429 (rate limited) or a 5xx status, using exponential backoff, and the default is `max_retries=2`. When that default doesn't fit your workload, change `max_retries`. One kind of 429 won't respond to retries: if your organization has reached its usage tier's monthly spend cap, attempts keep failing until access resumes, whatever retry count you set.